An elevator-maintenance company keeps technicians' visit notes in a Java service and wants Claude to tidy them up through its AWS account. The developer expected to find a separate client class for Bedrock.

In the Java SDK, Claude in Amazon Bedrock (`bedrock-mantle`) is reached through a backend plugged into the regular builder. With `anthropic-java` and `anthropic-java-bedrock` installed, pass `BedrockMantleBackend.fromEnv()` to `.backend(...)` and start with a greeting:

```java
import com.anthropic.bedrock.backends.BedrockMantleBackend;
import com.anthropic.client.AnthropicClient;
import com.anthropic.client.okhttp.AnthropicOkHttpClient;
import com.anthropic.models.messages.Message;
import com.anthropic.models.messages.MessageCreateParams;

void main() {
    AnthropicClient client = AnthropicOkHttpClient.builder()
        .backend(BedrockMantleBackend.fromEnv())
        .build();

    Message message = client.messages().create(
        MessageCreateParams.builder()
            .model("anthropic.claude-opus-5-5")
            .maxTokens(1024)
            .addUserMessage("Hello, Claude")
            .build()
    );
}
```

No region appears in the code because `fromEnv()` finds it through the default AWS Region provider chain, which also checks the AWS config file and EC2 instance metadata. Claude Opus 5.5 isn't marked Open, so check its access criteria in the AWS console.